A company offering project-tracking tools for construction firms has four Claude connectors served under one OAuth app. An admin working in a staging workspace of the Claude Console tries to send them to Anthropic for review, and the request fails.

Review requests for sign-up from your connector, the beta feature that offers **Continue with Claude** to people adding a connector, have to come from the organization's default workspace. A request from any other workspace fails. The admin proceeds like this:

1. Switch to the default workspace in the Console.
2. Open the **Settings** tab of the OAuth app that the live server uses, and click **Submit for review** under **Connectors**.
3. In the **Submit connectors for review** dialog box, select the connectors whose servers use this app's client ID, up to 10 of them.
4. Click **Submit for review**.

All four connectors fit in one request.